People who look up a decision later will lack the background that the decision makers had at the time. For that reason a written record of it should describe the context generously, name both the participants and the person who made the final call, and be drafted near the moment of the decision instead of weeks afterward. These are tips for Architecture Decision Records (ADRs) given in the stakeholder-update skill of Anthropic's product-management plugin, which lives in the knowledge-work-plugins repository.